**What access should I request from our org owner before setting up OpenTelemetry tracing for Claude?**

*I'm filing a ticket and would rather ask once.*

It depends on which kind of tracing you plan to use. SDK tracing, set up in code with the Anthropic SDK, requires no permission, so you can start on it without a ticket. API tracing, set up by adding a destination in the Claude Console or with the Admin API, requires the Admin permission. Combining the two does not lower that bar: running SDK tracing and API tracing together also needs Admin. If you want anything that only API tracing provides, such as Managed Agents turns or server tools, ask for Admin or have an admin add the destination.